**Did the stream report an error, or did the connection break? (Go)**

A failed stream in the Claude API Go SDK raises one practical question: whether an error event arrived or the transport gave out. Dropped connections, failed connections and client timeouts share a trait, which is that they surface as a non-`nil` error that isn't a `*anthropic.Error`. An error event does carry that type, and the test that finds it is `errors.As(stream.Err(), &apierr)`.

```go
err := stream.Err()
var apierr *anthropic.Error
switch {
case err == nil:
	// no error
case errors.As(err, &apierr):
	// the stream carried an error event
default:
	// timeout or connection problem
}
```